**Finance asked me to justify the `$/run` and `spend` columns in our Claude hill-climbing status table. What's behind them?**

Both come from `cost_usd`, a per-row figure for each line of `results.jsonl` in the `/claude-api hillclimb` eval loop. When the full report viewer is on disk, it derives `cost_usd` from each row's `model` and `usage`. Otherwise the figure is computed at reporting time from current model prices, with cache writes charged at 1.25× the input rate. Cache read pricing differs by model, so use the rate for the row's model.

The loop's `_state.json` can also carry rates:

```json
"prices": { "my-custom-model": {"in": 2.0, "out": 8.0} }
```

The eval runner itself never computes cost.